The `diligence-grid` agent in anthropics/claude-for-legal is deployed with the `deploy-managed-agent.sh` script after its environment variables are exported. Its README lists `ANTHROPIC_API_KEY`, `BOX_MCP_URL` and `GDRIVE_MCP_URL`, and marks two more as optional. `IMANAGE_MCP_URL` needs the toolset default set to enabled if it is used, and `DEFINELY_MCP_URL` supports clause-structure QA of the normalizer pass.

```bash
export ANTHROPIC_API_KEY=sk-ant-...
export BOX_MCP_URL=...
export GDRIVE_MCP_URL=...
export IMANAGE_MCP_URL=...          # optional; set the toolset default to enabled if used
export DEFINELY_MCP_URL=...         # optional; for clause-structure QA of the normalizer pass
../../scripts/deploy-managed-agent.sh diligence-grid
```